**Design note: what the `mcp-tunnel` Secret holds in a programmatic MCP tunnel deployment**

MCP tunnels are in research preview on Claude Platform. When the Anthropic Helm chart is installed with programmatic access, its setup component authenticates through Workload Identity Federation (WIF) and writes a Kubernetes Secret called `mcp-tunnel`. That Secret serves several purposes.

It records which tunnel belongs to the deployment. Given an empty `tunnel.id`, setup creates a tunnel and saves the ID and domain in the Secret. The new tunnel goes to the workspace targeted by the federation rule, meaning the organization's default workspace unless `api.wif.workspaceId` says otherwise.

It prevents duplicates. Setup runs again during upgrades and token rotation, and each later run picks up the stored tunnel ID. A second tunnel is never created.

It feeds configuration. As long as `setup.enabled` is true, the chart draws the tunnel domain from the Secret and injects it as a `-tunnel-domain` flag. A deployment with setup disabled must state `gateway.config.tunnel_domain` explicitly.

It also carries the sensitive material, namely the tunnel token and the TLS private keys. This makes it the data at rest to guard, and your organization's usual practices for protecting Kubernetes Secrets should cover its namespace.

The WIF settings in `values.yaml` are a different case:

```yaml
api:
  wif:
    federationRuleId: "fdrl_..."
    organizationId: "00000000-0000-0000-0000-000000000000"
```

Everything under `api.wif.*` is an identifier and not a credential. Helm keeps these values in its release-history Secrets, and their presence there poses no risk.